A support engineer at a software company has a customer reporting errors that started sometime yesterday afternoon. He wants to look through the application's recorded messages and also see what else happened in the system around then. All of it is stored in Datadog.

The Datadog connector for Claude, listed on Claude's marketplace, has tools for both kinds of record. For logs, the text records that applications write as they run, it offers two tools: `search_datadog_logs` and `analyze_datadog_logs`. For events it also offers two: `search_datadog_events` and `aggregate_events`. The connector lets him work with Datadog telemetry from Claude in natural language, so once it is added he can ask about yesterday afternoon's errors in plain words, with these four tools available for the log and event side of the question.